**How to manage spend limits with the Claude API**

The Claude API's beta organization endpoints cover three jobs around spending: maintaining the limits, seeing how members stand against them, and answering requests for a higher limit.

1. Set a limit by sending a POST to the spend limits collection.

```
POST /v1/organizations/spend_limits
```

2. Review what exists. A GET on the collection lists the organization's spend limits, and a GET with an ID retrieves one of them.

```
GET /v1/organizations/spend_limits
GET /v1/organizations/spend_limits/{spend_limit_id}
```

3. Check the member view. List Effective Spend Limits shows each member's effective spend limit together with that member's period-to-date spend.

```
GET /v1/organizations/spend_limits/effective
```

4. Read the spend limit increase requests. The list is ordered with the most recent request first, and a single request can be retrieved by its ID.

```
GET /v1/organizations/spend_limit_increase_requests
GET /v1/organizations/spend_limit_increase_requests/{spend_limit_increase_request_id}
```

5. Decide on a request that is pending. Approval and denial are separate POST actions on the request's own path.

```
POST /v1/organizations/spend_limit_increase_requests/{spend_limit_increase_request_id}/approve
POST /v1/organizations/spend_limit_increase_requests/{spend_limit_increase_request_id}/deny
```

6. Remove a limit that is no longer wanted. The DELETE uses the same ID path as the single-limit GET in step 2.

```
DELETE /v1/organizations/spend_limits/{spend_limit_id}
```

Limits and increase requests are separate resources with separate identifiers, `spend_limit_id` and `spend_limit_increase_request_id`.